The Intuit QuickBooks Plugin lets a user request financial reports from Claude in plain language. Reports named in its claude.com listing include profit and loss, balance sheet, cash flow, trial balance and general ledger. The same list covers aging reports for Accounts Receivable (A/R) and Accounts Payable (A/P).